Text that one Claude model began and was cut off from finishing may be written afresh by the model that replaces it. On the Messages API, this happens when a refusal moves the request to a fallback model while Resumable Messages is on: the fallback model begins the interrupted text over. An app that sends `fallbacks` for server-side fallback, which is in beta, should expect this restart whenever it also has Resumable Messages enabled.